`Dictionary<string, BetaManagedAgentsAgentCustomToolUseEvent>` and `HashSet<string>` are the two collection types that hold custom tool state in a C# event loop for Claude Managed Agents (beta). The dictionary maps a call ID to a call that the client allowed and that is waiting for the server to echo the confirmation. The set lists the IDs of calls that already have a result. Both start empty and are declared before the loop:

```csharp
Dictionary<string, BetaManagedAgentsAgentCustomToolUseEvent> approved = [];
HashSet<string> closed = [];
```